**Our team lives in a ticket tracker and a docs tool. Does going AI-native mean migrating all of it to markdown files in git?**

No. Anthropic's article "The path to an AI-native SDLC: where and how to start," published December 17, 2026 by Louis Claxton, Reshmi Krishna and Bernard Park, says teams can keep their current tools and use markdown alongside them. SDLC stands for software development lifecycle. The rule the authors give works per artifact: for each one, such as a spec or a ticket, pick a single source of truth and link the two copies together. As a first step, they suggest adding a link from each record to its commit.